A logistics company's agent has dozens of tools, most of them seldom needed, and the engineer maintaining it notices that the list comes out in a different order on each call. That matters for cost. The Claude Messages API assembles the prompt in a fixed order with tool definitions rendered at the top, so any change to a tool definition, including reordering, breaks the prompt cache, the saved processed state that a matching prefix can reuse. Anthropic advises avoiding tool definitions that reorder themselves. For the seldom-needed tools, it recommends declaring all tools up front and marking the rarely used ones `defer_loading`. Tools marked this way stay out of the cached prefix and are appended into the conversation only when Claude looks them up with tool search, so the cache is preserved.